**Where Claude Cowork gets matter and billing data for a law firm review**

Running a budget variance check against the system of record takes matter files, budgets and invoice history. In Claude Cowork's outside counsel review, those come through the iManage connector. Checking off-pattern billing entries against the company's guidelines, and not against a sample, takes matter workspaces and billing detail. That material reaches Claude by way of the NetDocuments connector.